**Finding the TRES category for features, reports and platforms**

Choosing which blockchains and exchanges TRES Finance has enabled, along with their sync boundaries and filters, is Platform Collection. The timing, format and content of scheduled reports fall under Reports. Cross-org and subsystem reconciliation behavior has its own category, Reconciliation, while rewards tracking and position management for staking belong to Staking. Whether UI features such as pivot tables, vesting, payments or multi-entity are enabled is Dashboard & Features. The TRES Finance plugin for Claude Code defines these categories in its `tres-settings-management` skill.